Every time a city clerk types a question into a municipal records portal, the backend packs retrieved ordinance text into Claude's prompt to work out which ordinances matter. The developer maintaining it watches the prompts grow as decades of local law are added, and wants a leaner way to decide what to pull.

Summary indexed documents addresses this. It is an advanced form of retrieval-augmented generation (RAG), the usual way of searching documents with a language model, and it is meant for exploring large collections such as a legal corpus. Compared with traditional RAG methods, it ranks documents for retrieval more efficiently and uses less context.

For the portal, Claude produces one concise summary per ordinance. When the clerk asks something, Claude ranks those summaries by relevance to the question. The Claude Cookbook's summarization recipe includes a section on this approach with example code.